Claude Desktop automatically moves Claude Cowork projects that were created from a folder on the user's computer into the user's Claude account. Each project keeps its name, and after the move the original local project no longer appears in the projects list. On Pro, Max, and Ultra plans, this happens in Claude Desktop. On Team and Enterprise plans, it happens once Chat and Cowork unified, which combines chat and Cowork, is on for the user.